Claude Code can connect to Claude through several API providers, and the choice affects billing, authentication, and which features developers can use. An administrator who wants a given machine confined to certain providers can impose that on Claude Code v2.1.285 or later. The restriction belongs in endpoint-managed settings, under the key `allowedProviders`.